A browser, the Claude Console and an OAuth flow together produce credentials for calling the Claude API from the terminal. Those credentials are kept on the local machine, where Anthropic's `ant` CLI picks them up for its API calls. The command that starts this sign-in is `ant auth login`. On a host lacking a browser, the CLI has separate authentication options for signing in.